**Q: Claude for Manufacturing doesn't paste YAML in replies, so I take it there's no way to see the raw data?**

There is a way: ask for it, for example with "show me the YAML", and the skill is told to print it. The default concerns what the plugin's shared reply rules call a "record", a handoff to another skill or a store. Records include a contract payload (a downtime record, a geometry estimate), a register row, a pulse day record, a supplier bid record, a selection record and a sourcing-event row. Unasked, a record is never pasted as a raw YAML or JSON block, because a quality manager, buyer or estimator should not have to read 150 lines of field names to find out what happened.